**Ask an engineer: "My build bot keeps paying for uncached prompts"**

*I run a CI assistant on the Claude Messages API. Builds are async tools, so their results arrive late and I append them to `messages`. Prompt cache hits are erratic, and my token estimates run low. Where should I look?*

Start with when you declare the wait tool, the tool Claude calls to wait on a running build. If you add it only once a build turns out to be slow, `tools` changes mid-conversation and the cache is invalidated. Put it in the very first request and leave it alone, since adding or editing the entry can also fail the prefix check for preserved thinking.

Next, compare build times with the cache's lifetime. A wait that runs longer loses the cache. To hold it, take the request that Claude answered with the wait call and send it again with `max_tokens: 0` before the cache expires. That setting isn't permitted on every request, so verify that yours qualifies.

Then look at what precedes each late result. Following an empty response, or a response you omitted from the history, a late result can invalidate the cache from the previous result onward. Following a response that ends at a `compaction` block, the invalidation can reach back to that call's latest result before the block.

For the estimates, use token counting, which handles async requests under the same rules as a Messages request. A home-made tally can miss things that the count includes: the wait tool itself, text the API adds to results, and any call Claude still receives after a compaction summary.